`thinking: {type: "disabled"}` is the Claude API's explicit setting for turning thinking off, and Fable 5/5.1/5.2 and Mythos 5/5.1/5.2 do not support it. These models return HTTP 400 for it at any effort level, so changing `effort` does not help. Omit the `thinking` parameter entirely instead. Opus 4.8 and Opus 4.7 behave differently and accept the setting.

Remove this field when the target is one of these Fable or Mythos models:

```json
{"thinking": {"type": "disabled"}}
```